A logistics company has negotiated discounted pricing for Claude on Amazon Bedrock. Its routing team wants to start sending shipment notes to Claude Platform on AWS, the Anthropic-operated offering billed through AWS Marketplace, this week and assumes the discount can be backdated later.

It cannot. A private offer's discount on Claude Platform on AWS begins when the offer is accepted, and usage from before that moment is never discounted retroactively. Because the company holds an Amazon Bedrock private offer, it should talk to its Anthropic or AWS account representative before signing up, so that the discount covers the very first request.

Order also matters for a company moving from an existing Anthropic organization. When that move involves a private offer, the AWS Console sign-up should be finished before the offer is accepted.